Remote MCP is the connector offered in Remote's listing in the Claude marketplace. According to that listing, it "gives any AI tool a live, secure connection" to Remote's global employment infrastructure. The infrastructure in question is what Remote says it operates: contracts, payroll, compliance, legal entities, org structure, and time off. The words "live" and "secure" are the listing's own description of the connection.